A handful of rows in a used-bookstore catalog came out broken, yet the import logs show only successful responses. The importer asks Claude Sonnet 5.6 for structured output and saves anything that arrives with HTTP status 200.

Status alone is not enough on Claude Opus 5.6 or Claude Sonnet 5.6. When the output never matches its schema, the response is still a 200, and the failure is signaled in the stop reason:

```json
{"stop_reason": "schema_enforcement_failed"}
```

The importer should read `stop_reason` on each response and set aside any record that carries this value instead of writing it to the catalog.

Amazon Bedrock reports the same case differently, as a 400. If the bookstore runs the importer on both the Claude API and Amazon Bedrock, it needs the `stop_reason` check for the first and error handling for the second.